**The exact match rule for project tags**

Exact match is the rule that the Claude Admin API applies to names and values in project tag requests (beta). Each name in `tags` has to be identical to the `key` of a tag key, letter case included, so `Team` does not match a tag key whose `key` is `team`. Values are compared just as strictly. Unicode form matters as well: one text written in two Unicode forms counts as two separate values.